`scim_directory_sync_actor` is an `actor.type` value in the Claude Compliance API Activity Feed. It means an identity provider, such as Okta, Microsoft Entra ID or JumpCloud, pushed a change through SCIM directory sync. The actor carries `workos_event_id`, `directory_id` and `idp_connection_type`. The last of these is nullable, and example values include `OktaSCIMV2` and `AzureSCIMV2`.